# Reference Card: Web-Specific Actions in the Browser Automation Demo

The Browser Automation Demo (`browser-use-demo`) in Anthropic's claude-quickstarts repository illustrates browser automation with Claude and Playwright. Its browser tool has seven actions that computer use, Claude's general desktop control, does not offer. Like every other action in the demo, they are implemented as methods in `browser_use_demo/tools/browser.py` using Playwright's async API. In the table, a ref is an identifier for an element on the page.

| Action | What it does | Input |
|---|---|---|
| `navigate` | Goes to a URL, or moves through history with "back" or "forward" | Requires text |
| `read_page` | Gets the DOM tree with element refs | `text="interactive"` filters it |
| `get_page_text` | Extracts all text content from the page | None listed |
| `find` | Searches for text and highlights matches | Requires text |
| `form_input` | Sets a form element's value directly | Requires ref and value |
| `scroll_to` | Scrolls an element into view | Requires ref |
| `execute_js` | Runs JavaScript code in the page context | Requires text with the JS code |

The required inputs sort the actions into groups. Three of them, `navigate`, `find` and `execute_js`, need text, and the text means something different each time: a destination, a search term or a script. Two of them, `form_input` and `scroll_to`, need a ref, and `read_page` is the action whose output includes element refs. Reading comes in two forms, since `read_page` gives the page's structure and `get_page_text` gives its text.